**Sample prompt for a hands-on regression plot**

*Q: Example prompt for an interactive regression thing in Claude?*

This one works in a Claude.ai chat with nothing attached:

```
I'm learning linear regression and I can do the formula but I don't get it. Can you give me something where I can mess with the data points myself and watch what happens to the line? I want to actually feel why one weird point can throw the whole thing off. Can you help me visualize?
```

It names the topic, admits that the calculation is fine while the understanding is missing, and asks to handle the points. Those interaction verbs lead Claude to build an empty scatter plot where you place and drag points.